To interpret the number on a spend cap in the Claude platform's organization API, a reader needs its unit. That unit is the organization's billing currency, given as an ISO 4217 code in the `currency` field of the `SpendLimit` object, and it applies to `amount`. To learn when the cap first came into being or when it last changed, the reader checks two RFC 3339 datetimes on the same object: the creation time is `created_at`, and the last modification time is `updated_at`.